**`message_delta` carries the stop fields of a streamed Claude API response**

`message_delta` is the stream event to read for a refusal on the Claude API. Its `delta` delivers two fields: `stop_reason`, which equals `"refusal"` when the request was declined, and `stop_details`, the object describing that refusal. A `delta` excerpt for a refusal with no named category looks like this:

```json
{
  "stop_reason": "refusal",
  "stop_details": { "category": null, "explanation": null }
}
```